**List Workspace Members (Claude API)**

List Workspace Members is the Claude API operation that lists the members of a workspace. It belongs to the organization Workspace Members resource and uses the GET method:

```
GET /v1/organizations/workspaces/{workspace_id}/members
```

The path has one placeholder, `{workspace_id}`, which is replaced with the ID of the workspace, and it ends at `/members` with no user ID after it. Of the five Workspace Members operations, List is one of two that use GET; the other is Get Workspace Member.